**Q:** I'm on a Team plan, so I figured `/big-bets` in Claude Code would just work. It won't run. Isn't it included for everyone on Team?

**A:** No. `/big-bets`, the Claude Code command that finds high-value work, needs a Max, Ultra, or Enterprise plan, or a Premium Team seat. It isn't available on Standard seats, and it says so with `/big-bets isn't available on Standard seats`. The command also requires auto mode; without it you see `/big-bets needs auto mode`.

Your organization can be the blocker as well. `Ask your admin to turn on /big-bets` means that an admin has to enable the command, and `/big-bets` can also be stopped by `Your organization doesn’t allow this upload`. The exact message tells you which condition failed.